**What a claimed work item carries**

A work item is what a worker or poller claims from the work queue of a self-hosted environment in Claude Managed Agents (beta). It includes the ID of the session to run. It does not include that session's metadata. File references stored in `metadata`, such as an S3 path, therefore can't be read from the work item, and your code has to use the session ID to retrieve the session.